**An index of 250 million+ scholarly works**

More than 250 million scholarly works and 100 million+ author profiles are the figures that the Claude marketplace gives for one free, open research index. Journal articles, preprints, books and datasets all count as works there, citations tie the works to one another, and author profiles link out to institutions, journals, funders and topics. The index is OpenAlex, and these numbers are the claim of its own listing, which carries the tagline "Search 250M+ research papers, citations and authors".